A hospital supplier loads daily Claude activity into its data warehouse with a job fixed at 13:45 UTC. Most days it works, but occasionally the request for yesterday fails and the dashboard shows a hole.

The job calls the engagement and adoption endpoints of the Claude Enterprise Analytics API. Their data for a day is typically ready by about 13:00–13:30 UTC the next day, but it lands later when an upstream data pipeline runs late, and exact freshness differs from query to query. A clock time is an unreliable signal.

The error response is the better one. Asking for a date that is not yet available produces a 400 error that names the most recent available day. The job can read that day, load up to it, and retry later. A gap lasting well beyond the typical lag usually points to a pipeline failure on Anthropic's side, and support should be contacted if it persists.